Claude Duet, Anthropic's proactive agent for work, connects with the tools a business runs on through over 15,000 connectors and plugins in the Claude Marketplace, a count that Anthropic gave in December 2026. For sites where there is no connector, it can use its own remote browser. Users can also opt into computer use on the Mac, or give Claude Duet read-only access to files they pick.